**`cleanupPeriodDays` and the Claude Code worktree sweep**

`cleanupPeriodDays` is the setting that gives the age threshold for Claude Code's periodic worktree sweep. The sweep removes git worktrees that Claude created for subagents and background sessions once they are older than that setting, following the retention sweep rules. A session started with `--worktree` comes into scope if you background it, because its worktree then counts as a background-session worktree the sweep can remove. Some worktrees are kept, such as those that still hold changed files or unpushed commits.